An outage can look like a convenient moment to adopt another setup file for your bucket, but that's the wrong move in the Enterprise Frontier Safeguards (EFS) beta. When Anthropic's access to a customer-owned Amazon S3 bucket has been taken away, the goal is an identical restoration of the previous IAM roles. The file you deployed earlier is the reference, and the original setup stays as it is. This rule about keeping the same setup covers roles with fixed names such as `anthropic-efs-ingest`.